A team lead at a private-equity firm is reviewing a newly generated deck skill before sharing it and wants a checklist of what its instructions should contain. For skills made by ppt-template-creator in Anthropic's anthropics/financial-services repository, the SKILL.md states the template's width, height and number of layouts near the top. It has a Key Layouts table with columns for index, name and use, such as cover slide, bullets or two-column. Each layout gets a Placeholder Mapping table listing idx, type, position and use, and including exact positions there is marked critical. A Content Area Boundaries section follows. The front-matter description says to use the skill when creating company-branded pitch decks, board materials or client presentations.